Tired of copying a new API key into repository secrets, the developer of a chess-coaching site wants GitHub's own job identity to sign in when the workflow updates her Claude agents.

Workload Identity Federation does this for `ant apply`, the `ant` CLI command (version 1.30.0 or later) that creates and updates Claude API resources from files. Four environment variables name the federation rule, the organization, the service account and a file that holds the identity token:

```yaml
env:
  ANTHROPIC_FEDERATION_RULE_ID: fdrl_...
  ANTHROPIC_ORGANIZATION_ID: 00000000-0000-0000-0000-000000000000
  ANTHROPIC_SERVICE_ACCOUNT_ID: svac_...
  ANTHROPIC_IDENTITY_TOKEN_FILE: /tmp/gha-jwt
```

Before the apply step, fetch the GitHub OIDC token and write it to that file:

```bash
curl -fsS -H "Authorization: Bearer $ACTIONS_ID_TOKEN_REQUEST_TOKEN" \
  "$ACTIONS_ID_TOKEN_REQUEST_URL&audience=https://api.anthropic.com" \
  | jq -r .value > "$ANTHROPIC_IDENTITY_TOKEN_FILE"
```

The job needs the `id-token: write` permission to request the token, and the identity must reach the organization and workspace recorded in the lockfile, `claude-lock.json`.